Source code alone doesn't reveal how an application is deployed, who is able to reach it, or which risks the team has chosen to accept. Those facts affect which issues Claude flags and what rating they get, so Claude Security (in beta on Enterprise plans) lets you supply them yourself. The information is stored per project, in that project's threat model.